# Commit log: a Python refactoring agent goes from Claude Opus 4.1 to Claude Opus 5.6

These annotated commit messages trace an example Messages API migration in the Python SDK.

**1. Delete three obsolete beta headers.** Removed `output-128k-2025-02-19`, `token-efficient-tools-2025-02-19`, and `interleaved-thinking-2025-05-14`. Code coming from Claude Opus 4.1 doesn't need them on Claude Opus 5.6.

**2. Move fine-grained streaming onto the tool.** Dropped `fine-grained-tool-streaming-2025-05-14`. Our user-defined `write_file` tool needs fine-grained streaming, so it now has `eager_input_streaming: true`. Our other tools don't need it and stay unchanged.

**3. Raise `max_tokens` to 128,000 and stream.** Claude Opus 5.6's thinking is counted against `max_tokens`, which means a small limit can end a long turn early. The recommended starting points are 128,000 for agentic coding or 64,000 for other work at `xhigh` or `max` effort. Refactoring is agentic coding. Responses at those limits should be streamed, so the agent loop now streams.

**4. Try a task budget.** A task budget (beta) informs the model of how many tokens are available for one full agentic loop. It is a recommended change for code from Claude Opus 4.1, 4.5, 4.6, 4.7, or 4.8. Added the header it requires, `task-budgets-2026-03-13`, to the agent loop's requests.

**5. Recognize refusals in the summary helper.** The safety classifiers on Claude Opus 5.6 can decline a request, and the stop reason reports it:

```python
response = client.messages.create(...)

if response.stop_reason == "refusal":
    # Handle refusal appropriately
    pass
```

The handler can read the refusal category from `stop_details.category`. The same field is `stopDetails.category` in Java and PHP, and `StopDetails.Category` in C# and Go.